**Looking for a place to upload the key**

The maintainer of a museum audio-guide generator has created an encryption key in Azure Key Vault and is now working out how to export it, assuming Anthropic needs to receive the key in order to protect stored data with it.

No export is involved. With customer-managed encryption keys (CMEK) on Claude Platform, the key remains inside the customer's key management service (KMS), here Azure Key Vault, and never leaves it. Anthropic keeps no copy. The arrangement works because the key's job is to wrap and unwrap data keys, the keys Anthropic uses to encrypt stored data. Anthropic asks the KMS to perform each wrap or unwrap, and data keys are what cross between Anthropic and the customer's cloud. A key in AWS KMS or Google Cloud KMS stays put in the same way.